Code executing in an agent session could gain access to all stored files if a Docker Compose deployment of self-hosted Claude Managed Agents authenticates to its bucket the wrong way. The exposure comes from using the host's cloud role, which session code could take for itself. That risk is why a bucket that stores files for the Files API, a preview feature on self-hosted servers, gets its own credential.